Terraform can only notice changes to a telemetry destination's workspace list if it is able to read that list. On Claude Platform on AWS, lacking one particular action leads Terraform to warn, and changes to the list then go unseen. For the Anthropic Terraform provider's `anthropic_telemetry_destination` resource, the action that grants this read is `ListAccountTelemetryDestinationWorkspaces`.